Something old has to come out when a new instruction needs to go into a full Claude Code project file. That trade keeps the file tight, which is worthwhile because its contents are prepended to each turn and use context-window space on every message, even though prompt caching lowers the dollar cost. The file in question is `CLAUDE.md`, and the guideline for when it counts as full is roughly 200 lines: it should stay under that length.